**Q: With Omnisend MCP, who decides when a campaign goes out? My understanding is that it stays my call.**

Your understanding matches the Claude marketplace listing for Omnisend MCP, the plugin for working on Omnisend marketing from Claude. The listing puts it this way: "Review and edit your drafts, then decide when to send campaigns or activate automations." The order it describes has two steps. First you look over your drafts and edit them. After that, you choose the timing, which means when to send in the case of a campaign and when to activate in the case of an automation.